**Correlating messages and adjusting truncation in Claude Code telemetry**

Teams reading Claude Code's OpenTelemetry logs gained two things on July 18, 2026, in version 2.1.214. To correlate events at the level of a single message and to trace the provenance of a tool, log events began carrying `message.uuid`, `client_request_id` and `tool_source`. Content attributes had a truncation limit of 60 KB, and that limit became configurable through `CLAUDE_CODE_OTEL_CONTENT_MAX_LENGTH`.